Raising or lowering the effort level midway through a cached Claude API conversation can cost the messages cache. On some models the loss can extend to the tool and system caches. Code that starts sending the default value explicitly, after previously omitting it, makes an equivalent request, because the explicit default equals omission. The setting involved is `output_config.effort`.